**Q: The async call that was running at my `compaction` block has now finished. OK to delete the earlier messages?**

Not on that basis. With compaction at a token threshold (the `compact_20260112` edit) on the Claude Messages API, you can normally drop the messages that come before a `compaction` block. Async tools create an exception: if a call was still running at the block, those messages must stay so that the call can still accept results.

The end of the call doesn't release them, so keep them afterward as well. Compaction at a token threshold has its own rules for when an async tool call is still running, including when the messages can be dropped again. Follow those before deleting anything.